A result delivered in a thread arrives without the dashboards or documents that a person would normally compare it against, so the means of checking it has to be arranged in advance. Linked sources let the reviewer trace an answer, and a split between verified and inferred statements shows which is which. A rubric for a good result is a third option. Asking for or supplying these is how a user builds verification into a Claude Tag request.